**Q: Our office network uses a proxy, and the network team handed me a PAC file URL. How do I tell Claude Desktop on 3P about it?**

Use `egressProxyPacUrl`, which the app names Proxy auto-config (PAC) URL. If you have the address of the proxy server itself, the key is `egressProxyUrl`, named Proxy server URL. Both are managed-configuration keys in the Connection category of Claude Desktop on 3P (third-party).

Neither proxy key has the Admin Console badge in the configuration reference, although most Connection keys do, so they aren't marked as working with that kind of deployment. The standard routes are an MDM profile, the local configuration file or a bootstrap server, unless a label in the key's entry says otherwise.